At an insurance firm, a developer has access to Claude through the company's Microsoft Foundry resource and wants to test a prompt from the shell before writing application code.

The `ant` CLI, the official Claude Platform command-line tool, supports Claude in Microsoft Foundry. She names the resource and supplies an API key from the Foundry portal, and `ant` sends its requests to that resource:

```sh
export ANTHROPIC_FOUNDRY_RESOURCE=my-resource
export ANTHROPIC_FOUNDRY_API_KEY=...
ant messages create \
  --max-tokens 1024 \
  --message '{role: user, content: "Hello, Claude"}' \
  --model claude-opus-5-6
```

The `--foundry-resource` flag is another way to set the resource. On Foundry, `--model` expects the name of her deployment. That name defaults to the model ID, which is why `claude-opus-5-6` works here. If her administrator gave the deployment a different name, she passes that name instead.